A researcher switches an entry in Anthropic Sandbox Runtime (srt) from a string to the exact-path form, `{ "path": ..., "literal": true }`, which is never read as a pattern. He asks whether home-directory shortcuts and links still work, and whether he can keep `/**` at the end to mean everything inside.

For a literal-marked entry, `~` and relative paths are resolved as they are for a string. Symbolic links are followed as for any path without the characters `*`, `?`, `[` or `]`, and a marked allow has no check for them.

A trailing `/**` is part of the name, so it would not mean "everything inside". To name the folder he leaves it off:

```json
{
  "filesystem": {
    "allowWrite": [{ "path": "~/[WIP] project", "literal": true }]
  }
}
```